**The workforce pool exists and the IdP client is registered. Which settings do I push to Claude Desktop on 3P, and what will users see?**

In-app Workforce Identity sign-in to Google Cloud's Agent Platform (formerly Vertex AI) takes two keys in the managed configuration. `inferenceVertexWorkforceOidc` describes the OIDC client you registered in your IdP. `inferenceVertexWorkforceAudience` holds the audience of the workforce pool's provider, in this form:

```
//iam.googleapis.com/locations/global/workforcePools/POOL/providers/PROVIDER
```

Replace `POOL` and `PROVIDER` with the values for your own pool and provider. Once the configuration reaches a device, the app shows a **Sign in with Google Cloud** page on first launch, and users sign in with their corporate identity.